**Which screen holds the Security posture permissions for custom roles?**

*I looked around Security Center itself for somewhere to grant a group access. Wrong place?*

Go to the Roles settings page in claude.ai instead, under **Organization settings**: https://claude.ai/admin-settings/roles. You set up custom roles there and assign them to groups there as well.

Open a custom role's **Admin permissions** tab. If it has a **Security posture** row, choose **Can view** or **Can manage** in that row to grant access to the Security posture page. **Owner access** is not one of those settings. It has its own row on the same tab.

Two limits apply. The row isn't available in organizations on a HIPAA-ready Enterprise plan, and a custom role opens the page only for members whose role type on the Members page is **Custom**.